**`/ramp`**

`/ramp` is the interactive onboarding command in Anthropic's Claude for Law School Clinics plugin, and it addresses semester turnover. It reads the clinic handbook that the professor uploaded at setup and teaches it, adding low-stakes practice exercises (fake intake, practice draft, research roadmap) before the student touches a real case. `/ramp --card` generates a one-page student reference card covering commands, what Claude can and can't help with, and verification habits, to be handed out on day one. The semester-handoff skill is its end-of-semester mirror.